**Run on a mention, or run right away**

A workflow built on `anthropics/claude-code-action@v1`, the Claude Code GitHub Action, can behave in two ways. It can sit idle until a comment contains `@claude`, the default value of the `trigger_phrase` input. Or it can start working as soon as the event fires, which suits a scheduled job where nobody mentions Claude. The input that decides this is `prompt`: supplying it gives the immediate, automated run, and omitting it gives the wait-for-mention behavior.